No network use and a local Python implementation are the two technical points closing the description of a Claude marketplace plugin built around context size. That plugin prompts Claude for a handoff document after the context crosses a token threshold, compares CLAUDE.md and skill files with their size budgets, and supplies a measured git and handoff board when a session begins. Its name on the marketplace is Long Session.